No network access and no model calls are involved, and the one bundled script needs only python3 with its standard library; that script handles the sequence checks of the developability profile, called Part B. Checks that depend on structure draw instead on the structure predictors and python structure libraries (biopython, freesasa, DSSP) present in the session. These are the compatibility terms of binder-gauntlet, the method-only skill for validating designed protein binders in Anthropic's anthropics/life-sciences GitHub repository.